Extracting text from contracts, verifying citations and driving a run are separate jobs in the server behind Anthropic's Contract Reasoning skill, and each has its own file. A developer reading the code of the experimental Claude for Healthcare plugin, under `servers/documents/`, will find text extraction in `ingest.mjs`, the citation verification guarantee in `citations.mjs`, and the machinery for runs in `engine.mjs`.